**Q: We're on Canva Teams. Am I right that canva-creator can't autofill templates for us unless we have Enterprise?**

Correct, going by what the skill itself states. The canva-creator skill in Anthropic's small-business plugin says that Canva's Pro and Teams tiers have no autofill API, so on those plans the templates have to be selected manually from the user's library. Canva Enterprise, according to the skill, can autofill from brand templates. Your Canva tier is one of the items that Claude confirms in the pre-flight check, before it builds the posting calendar in Stage 1, so the manual or autofill route is known before any designs are generated.